An AI assistant told to tutor may still slip into handing over answers, and a student finds out by running it on something real from their current coursework. Instructions that don't hold get adjusted, and the configuration is kept as a conversation guide to reuse later. The AI Fluency for Students course on Claude Academy advises this check, adjust and save sequence for testing an AI learning partner.